Once the Claude Office add-in's configuration contains any enterprise config key, users land on the enterprise connection screen, and by default that screen hides the **Back** button that returns to Claude.ai sign-in. Keeping that route open takes one manifest key, `allow_1p`. Setting `allow_1p=1` keeps the button on screen, while `allow_1p=0`, the value used if nothing is specified, leaves it hidden.

```bash
allow_1p=1
```